**Checklist for authors of MCP stdio servers**

Check a Model Context Protocol (MCP) server against these items before release. They cover the stdio transport in specification version 2026-07-28, where the server runs as the client's subprocess, reads from `stdin`, and writes to `stdout`.

**Does `stdout` carry only valid MCP messages?** Writing anything else there is prohibited at the MUST NOT level, and that covers banners and debug prints. The client is bound by the mirror rule and MUST NOT put anything other than valid MCP messages on the server's `stdin`.

**Is the output free of JSON-RPC requests?** A server MUST NOT write requests to `stdout`. When it needs to interact with the client, the interaction is carried in an `InputRequiredResult` reply, following the Multi Round-Trip Requests pattern.

**Does the process exit when its input ends?** A server SHOULD exit promptly when standard input is closed or a read returns end-of-file. That event is the primary signal for graceful shutdown and the only portable one. Honoring it reduces the need for the client to terminate the process by force.

**If the server stops on its own, does it do so the defined way?** A server MAY initiate shutdown by closing its output stream to the client and exiting.

The read loop for the third item is short in pseudocode:

```
loop:
    read one line from stdin
    if end-of-file: exit
    handle the message
```